**Enforcing a retention limit on locally stored add-in data**

Roaming-profile cleanup, reimaging, and similar device profile lifecycle measures are the practical way to cap how long Claude's Office add-ins keep data on a device. No add-in setting does this job. An administrator cannot set a retention window, an organization's custom data retention settings do not carry over, and nothing stored locally ages out except the sensitivity label list. These limits apply to Claude for M365, which keeps its data in the browser storage of the webview that Office provides.